Managing vendors, documenting processes, handling change, planning capacity, and tracking compliance are the jobs that keep an organization running efficiently. A person who does this work in Claude Cowork can find all five areas covered by one plugin, named Operations. A procurement lead preparing a vendor renewal, for example, would add Operations to get its `/vendor-review` skill, provided an admin who manages plugins has made it available.